**Gateway model discovery in Claude Code**

Model discovery lets Claude Code query an LLM gateway's `/v1/models` endpoint at startup and add the models it returns to the `/model` picker. It applies when `ANTHROPIC_BASE_URL` points at a gateway that exposes the Anthropic Messages format, and it is off until `CLAUDE_CODE_ENABLE_GATEWAY_MODEL_DISCOVERY=1` is set. One setting overrides the display: if the developer or an administrator sets `replaceBuiltInOptions` in a `modelPicker` lineup, Claude Code hides the discovered models from the picker.